Dana runs business development at a small buyout fund. Her week goes to finding companies worth approaching, checking whether anyone at the firm already knows them, and writing to their founders. She wonders whether Claude has an add-on built for that work.

The Claude marketplace on claude.com lists a plugin called Private Equity. Its listing describes it as "Private equity deal sourcing and workflow tools: company discovery, CRM integration, and founder outreach." Those three items match Dana's three chores: company discovery finds the targets, CRM integration connects to the customer relationship management system where relationships are recorded, and founder outreach handles the first contact.

To get it, Dana opens the listing at claude.com/marketplace/plugins/private-equity and selects "Add to Claude." She can then try a prompt like the listing's example: "Source acquisition targets in the healthcare IT space with $20-50M revenue".